A project pinned to a release of the Claude API TypeScript SDK older than 0.136.0 can still stream tool input as it is generated. It builds the tool first, copies the result with object spread, and adds the flag beside it, as shown here. After upgrading `@anthropic-ai/sdk` to 0.136.0 or later, `eager_input_streaming: true` moves inside the options passed to the beta helper `betaZodTool({...})`.

```typescript
import { betaZodTool } from "@anthropic-ai/sdk/helpers/beta/zod";
import { z } from "zod";

// Before 0.136.0
const getWeather = {
  ...betaZodTool({
    name: "get_weather",
    description: "Get current weather for a location",
    inputSchema: z.object({ location: z.string() }),
    run: async ({ location }) => `72°F and sunny in ${location}`,
  }),
  eager_input_streaming: true,
};
```